**Worked example: grading JSON and regex output from Claude**

A developer is evaluating a prompt for Claude on Amazon Bedrock and uses a Python code grader, which is code that tries to parse each output. Two validators are involved:

```python
import json
import re

def validate_json(text):
    try:
        json.loads(text.strip())
        return 10
    except json.JSONDecodeError:
        return 0

def validate_regex(text):
    try:
        re.compile(text.strip())
        return 10
    except re.error:
        return 0
```

**JSON task.** Suppose the output is `Here is the object: {"region": "north"}`. `validate_json` strips surrounding whitespace and passes the rest to `json.loads()`. The leading sentence is not JSON, so `json.JSONDecodeError` is raised and the score is 0. Had the output been only `{"region": "north"}`, the call would have succeeded and returned 10.

**Regex task.** Suppose the output is `[0-9]+`. `validate_regex` hands it to `re.compile()`, which accepts it, and the score is 10. An output of `([0-9]+`, with its unclosed group, raises `re.error` and scores 0.

**Improving the prompt.** The JSON failure came from commentary, not from the object itself. To get better results from the code grader, the developer makes the prompt's instructions more specific by adding two lines:

```
* Respond only with Python, JSON, or a plain Regex
* Do not add any comments or commentary or explanation
```

The first line limits the reply to the three accepted formats. The second rules out introductions such as "Here is the object:", along with comments and explanations.